**Fields on Managed Agents thread objects**

Thread objects from `client.beta.sessions.threads.list` (Managed Agents beta API, Python SDK) expose what a cost report needs. `thread.agent.model.id` names the model, `thread.usage.output_tokens` counts output, and `thread.usage.list_cost` gives the list-rate cost with `amount` in cents. Grouping them by `parent_thread_id` and adding input-token counts produces per-role figures, including the workers' share of total input.

```python
for thread in client.beta.sessions.threads.list(session_id, betas=BETAS):
    role = "orchestrator" if thread.parent_thread_id is None else "worker"
    cost = float(thread.usage.list_cost.amount) / 100
    print(role, thread.agent.model.id, thread.usage.output_tokens, f"${cost:.2f}")
```